**The `config` of a Managed Agents environment**

The environment configuration tells Claude Managed Agents (beta) how to build a session's sandbox, covering networking and sandbox settings. File writes, bash commands, and other tool calls execute in that sandbox; web search and web fetch are the exceptions and run outside it. A Python SDK example:

```python
environment = client.beta.environments.create(
    name="quickstart-env",
    config={
        "type": "cloud",
        "networking": {"type": "limited", "allow_package_managers": True},
    },
)
```

Under `limited` networking, the `allowed_hosts` list still applies to web search and web fetch. This configuration lists no hosts, so those two tools would return no pages or search results.